False alarms keep coming from a cybersecurity vendor's spend monitor. It fires whenever a relabeled claude.ai project isn't reflected in the next report, and again whenever the per-department totals fall short of overall Claude spend.

Both conditions are normal for project tags, the labels that group Claude Enterprise usage and cost by a code such as `cost_code`. First, reports lag: a change can take some hours to reach them, so the monitor should wait before comparing. To confirm the tag itself, it can read the project's tags through the Admin API.

Second, coverage is partial. A project's tags count only for usage inside that project, and only in some Claude products. Some usage has no project at all, so the monitor needs room for spend that project tags don't cover. The Admin API for project tags is in beta for eligible Claude Enterprise organizations.